**Q: I've been getting 3024 from the Zoom Meeting SDK and keep re-pasting my SDK key and secret. That code means bad credentials, doesn't it?**

No, the bad-credentials code is 3023, an SDK authentication failure caused by an invalid SDK key or secret. Code 3024 means the account does not support using the SDK, and the step to take is verifying the license type.

The Windows troubleshooting guide in the partner-built Zoom plugin (anthropics/knowledge-work-plugins, SDK v6.7.2.26830) lists two more general errors in this area. Code 1002 is a wrong user password, so check the password. Code 1019 means web login was locked after 6 failed attempts, and reactivating it requires contacting support.